Code that parses the `file` object of an upload request can contain a bug that the built-in connectivity check of Inference hooks won't reveal. Those upload requests, called file frames, go to a Claude Enterprise organization's AI security server only when **Check files** is on (file checks are in beta) and a member uploads a file that a file check covers. No file frame is sent when an administrator runs **Test connection**.